Refusals and fallback pricing on Claude Platform, which determines when a declined request is billed and what a retry on another model adds, covers twelve models:

- `claude-fable-5-2`
- `claude-mythos-5-2`
- `claude-fable-5-1`
- `claude-mythos-5-1`
- `claude-fable-5`
- `claude-mythos-5`
- `claude-opus-5-6`
- `claude-opus-5-5`
- `claude-opus-5`
- `claude-sonnet-5-6`
- `claude-sonnet-5-5`
- `claude-haiku-5-5`